**Two prompts, one Python call to Claude: a big fixed one and a small "keep it short" one that just kicked in. Which goes where?**

The fixed prompt belongs in the top-level `system` list, marked with `cache_control`. The new instruction goes last in `messages`, as a system-role entry after the user's newest message:

```python
response = client.messages.create(
    model=MODEL_ID,  # must support mid-conversation system messages
    max_tokens=16000,
    system=[{"type": "text", "text": STABLE_SYSTEM, "cache_control": {"type": "ephemeral"}}],
    messages=history + [
        {"role": "user", "content": user_message},
        {"role": "system", "content": "Terse mode enabled - keep responses under 40 words."},
    ],
)
```

Here `client` is an `anthropic.Anthropic()` instance, `STABLE_SYSTEM` is your unchanging prompt, `history` holds the earlier turns and `user_message` is the latest input. Because `system` isn't edited, the cached prefix survives. No beta header is involved, but a model without support for mid-conversation system messages returns a 400.